**Which Go SDK release covers an admin task?**

Signing an organization's members out everywhere became possible in anthropic-sdk-go on 2026-11-05, with release 2.7.0. Generally available (GA) methods for analytics, spend limits and role-based access control (RBAC) came on 2026-11-02 in 2.5.0. The Admin API gained workspace rate-limit updates on 2026-10-20 in 1.83.0, and telemetry destinations, plus an endpoint for testing one, on 2026-10-14 in 1.81.0. Code that reads `name` on an RBAC role uses a deprecated field: Anthropic Go SDK 1.79.0 deprecated it on 2026-10-07 and introduced `display_name`.